`content` and `stop_details.explanation` split the work on a Claude refusal whose fallback credit token (beta) can continue the response. The former has nothing but the model's output, and the latter has the explanation of the refusal. When the fallback model continues, thinking stays on only if the partial output ended with a server or MCP tool result. After any other ending, the text is resumed directly.